Before a new tool is added for the sales team, Ingrid, the IT administrator at a furniture maker, writes a short inventory entry for it. The team wants Claude to reach their scheduling and customer records in Zeeg, and her form has two empty fields: the address that the integration connects to, and the country where that server runs.

The Claude marketplace listing for the Zeeg plugin supplies both. The plugin connects to the Zeeg MCP server, the server whose tools Claude uses to work with Zeeg scheduling, CRM and AI phone agents. The plugin's Zeeg connector connects to `api.zeeg.me`, and the listing says that the server is hosted in Germany.

Ingrid fills in the entry accordingly: plugin, Zeeg; server, Zeeg MCP server; address, `api.zeeg.me`; hosting country, Germany.